**The deprecated `output_format` field**

`output_format` is the Claude API field that carried the schema in the structured outputs beta, and it is now deprecated. Its replacement is `output_config.format`, which works without a beta header. A request may still use `output_format`, but only if it includes the `structured-outputs-2025-11-13` beta header. Sending the old field with that header missing results in a 400 error.